**My clinic client got an unfavorable result and I have to tell her. I figured the client-letter skill in the legal-clinic plugin could draft that for me, since it does client letters. Is that right?**

No. The `client-letter` skill in the legal-clinic plugin of anthropics/claude-for-legal keeps bad news out of its template letters, along with substantive advice and case strategy. Its stated scope is "routine only", meaning things like appointment confirmations and document requests. For the three excluded kinds of communication, the skill points you to the `/status client` command or to a conversation. Where the matter is substantive advice, the conversation it has in mind is one with your professor. An unfavorable result counts as bad news, so use one of those routes instead of a template.